Sending messages over SMS, WhatsApp, RCS or Twilio Email, placing and answering phone calls, and building voice AI agents are all tasks that one Claude Code plugin claims to support. The claim comes from the marketplace listing of the Twilio plugin, whose page on the Claude plugin marketplace is at claude.com/marketplace/plugins/twilio-developer-kit.